**The Dreams page in the Claude Console**

The Dreams page, at `https://platform.claude.com/workspaces/<workspace>/dreams`, is where the "Agents that remember — Memory stores and Dreaming" workshop (Code with Claude 2026, in anthropics/cwc-workshops) starts a dream. A dream is a batch job that distills past session transcripts into a new memory store. The user presses **Dream** and pastes in session IDs as a comma-separated list, which the workshop prints with:

```bash
echo "$HIST1,$HIST2,$HIST3,$SES_C,$SES_D"
```

`HIST1` to `HIST3` are seeded historical sessions, while `SES_C` and `SES_D` were created earlier in the workshop. Live progress of the dream appears on the same page.